**How do I stream Claude responses on Google Cloud?**

It depends on which of the two offerings you call. On Claude Models on Google Cloud (Anthropic managed), where Anthropic operates the Claude API, streaming is a setting in the request body:

```json
"stream": true
```

On Claude Models on Google Cloud (Google managed), where Google operates the models within its Agent Platform, streaming has an endpoint of its own, so the request URL ends in `:streamRawPredict`. If you are unsure which offering your code uses, look at the host: `claude.googleapis.com` is Anthropic managed, and an Agent Platform host such as `aiplatform.googleapis.com` is Google managed.